Claude Code's managed settings are a configuration of their own, separate from the configuration of Claude Desktop. An administrator who migrates Claude Desktop from a cloud provider to Claude Enterprise has to check them as one of the migration steps. On Windows, for example, they can live in the registry, in the `Settings` value under `HKLM\SOFTWARE\Policies\ClaudeCode`. They can also live on disk, in `managed-settings.json` and the `managed-settings.d` folder inside `C:\Program Files\ClaudeCode\`.